Some streamed tool input is too malformed for the Anthropic Python SDK to parse in any form. When a Claude API tool has `eager_input_streaming` on, that failure interrupts iteration while the `tool_use` block (Claude's tool call) is unfinished. An error `tool_result` is impossible without a `tool_use_id`, so the remedy is sending the turn again. The exception is `ValueError`, and a `try` around only `get_final_message()` misses it because the stream iterator raises it.

```python
try:
    with client.messages.stream(model="claude-opus-5-6", max_tokens=64000,
                                tools=tools, messages=messages) as stream:
        for event in stream:  # raised here
            ...
        response = stream.get_final_message()
except ValueError:
    ...  # re-issue the turn, bounded
```